A data engineer runs a sandbox setup through Claude Code and wonders why a value set in one command would come up empty in the next.

The `openshell-sandbox` skill for Claude Managed Agents explains that shell variables do not outlive a shell. Steps 6 to 8 of its NVIDIA OpenShell walkthrough share `$session`, `$environment` and `$sandbox`. A person keeps one terminal open, but in Claude Code each command runs in a new shell, so every command that uses them must start by setting them again:

```sh
session=sesn_...    # the ID you noted
environment=$(jq -r '.resources["./environments/self-hosted.yaml"].id' claude-lock.json)
sandbox=$(openshell sandbox list --selector "session=$session" --names)
```

The skill adds that in Claude Code, `./start.sh`, which starts the poller and is left running, should run in the background with its output sent to a file that can be read.